**What belongs on our welcome page so web sign-ups end up with the connector?**

*We added Claude sign-in to our web app. After login, people land on a welcome page. What should it offer so they can use us inside Claude?*

Put a **Connect to Claude** button on that page and point it at your connector's listing URL:

```text
https://claude.ai/directory/connectors/SLUG
```

Swap `SLUG` for the slug of your own listing. The button fills a real gap: signing in to your product, even with Claude, doesn't add your connector to Claude. The person still has to add it, and the link takes them to the listing where that happens. Signing in with Claude is a beta service, so endpoints, parameters, and behavior can change.